A Metricool sign-in and the Metricool connector are the route by which Claude carries out guided tasks such as finding the best posting times per network or reading the last 30 days of social account performance. The skills that operate through that connector and sign-in belong to the Claude marketplace plugin called Metricool Social Media Management.